After replacing a line like "be conservative" with an instruction to report every issue, a team still needs evidence that its automated reviewer now surfaces more real bugs. The way to get it is to try successive prompt versions on part of the team's evals or test cases; a subset is the suggested scope. For Claude Opus 4.8 review prompts, the gains to confirm through this iteration are in recall or in F1 score, the metric that combines precision and recall.